**An agent whose job stays on the web page**

Some assignments never leave a webpage, and Claude Platform has a tool meant for exactly that kind of work, separate from general computer use. On Claude Sonnet 5, which supports it alongside computer use, this is the browser use tool. Its identifier is:

```text
browser_toolset_20260801
```

The `browser_` prefix distinguishes it from the computer use toolset, `computer_toolset_20260801`.